**Q: After upgrading the Anthropic SDK, every Claude API call through our gateway returns 401. Same key as before, and the gateway picks it up from `X-Api-Key` like it always has. What changed?**

The header carrying the key probably changed. Releases of the Anthropic SDKs and the `ant` command-line tool that send API version `2026-10-21` by default put the API key in `Authorization: Bearer`. A proxy or gateway that reads only `X-Api-Key` misses it there, and the result is a 401 `authentication_error` even with a good key.

Fix this by changing the gateway to read the `Authorization` header. Microsoft Foundry clients are the exception: they don't send the key as `Authorization: Bearer`, so this cause doesn't apply to them. Check whether your new release defaults to `2026-10-21` to confirm the diagnosis.